# Allow compared with block in Claude Tag Bundle Domains

Every Bundle Domain in a Claude Tag Bundle carries an action, typed in the beta Claude API as `BetaClaudeTagBundleDomainAction`, which says what happens to the requests that the Bundle Domain covers. Two actions are defined, and more types can be added.

| | Allow | Block |
|---|---|---|
| Object | `BetaClaudeTagBundleDomainAllow` | `BetaClaudeTagBundleDomainBlock` |
| Type field | `type: "allow"` | `type: "block"` |
| Effect | Lets the requests through | Refuses the requests |

**What they share.** Both are set up with Create Bundle Domain, `POST /v1/organizations/claude_tag/bundles/{bundle_id}/domains`, and both act on requests in the sessions that can use the Bundle. They also share an exemption: in an Anthropic-hosted environment, neither applies to Claude's fetch tool, nor to API requests and Git operations on GitHub.

**The limit on an allow.** For a named host, an allow is narrow by default, reaching only `GET`, `HEAD` and `OPTIONS`. It can also take access away, since it stops other methods that only the environment allowed.

**The limit on a block.** A block is not always final. A Bundle attached closer to the channel can override it, so the refusal set in one Bundle may not be the outcome in every session.